# Design note: loading Claude for Government analytics into a reporting table

**Scope.** A scheduled job reads daily rows from the Claude for Government Analytics API (beta) and stores token usage and estimated cost.

**Envelope.** Each response has four top-level fields: `data`, `has_more`, `next_page`, and `data_refreshed_at`. A page holds up to `limit` rows, where `limit` can be 1 to 1000 and is 1000 when unset. The job keeps reading while `has_more` is true, sending the previous `next_page` value as `page`.

**Row identity.** One entry in `data` stands for one period and one combination of the fields being grouped by, so the table's key is `starting_at`, `ending_at`, and the contents of `group`.

**Usage columns.** Rows from `/usage` carry a `usage` object, and each of its fields gets a column:

- `uncached_input_tokens`, `cache_read_input_tokens`, `output_tokens`, and `total_tokens`
- `cache_creation`, flattened into `ephemeral_1h_input_tokens` and `ephemeral_5m_input_tokens`
- `server_tool_use` and `requests`

**Cost columns.** Rows from `/cost` replace `usage` with `cost`:

```json
"cost": {
  "currency": "USD",
  "amount": "288.678000",
  "list_amount": "288.678000",
  "requests": 73
}
```

Although `currency` says `USD`, `amount` counts cents, and this row is worth roughly $2.89. The column is named for cents and described as an estimate. It covers usage on self-managed tiers, while usage on Anthropic-managed tiers, which the seat price covers, adds `0`.

**Gaps.** The API omits any day, hour, member, product, or model that had no usage. The job fills a gap with zero only when the period ends at or before `data_refreshed_at`, the time up to which the figures run. Gaps after that point stay empty.